# Worked example: finding the minimum Anthropic Java SDK version for a Claude application

A team on Anthropic Java SDK 2.51.0 lists six requirements and looks up the release that met each one.

1. **Call `claude-opus-5`.** The SDK added this model in 2.52.0 (2026-07-24). The running minimum is 2.52.0.
2. **Read union types with less branching.** A union is a value that can be one of several variants. Accessors for properties shared across variants came in 2.53.0 (2026-08-07), and a typed discriminator enum accessor on discriminated unions followed in 2.54.0 (2026-08-13). The minimum rises to 2.54.0.
3. **Combine `Class<T>` structured outputs with other output options.** `StructuredOutputConfig` was added for this purpose in 2.54.0, so nothing moves.
4. **Point the Vertex client at a different base URL.** Overriding it was also allowed in 2.54.0.
5. **Use the computer use and browser use toolsets.** These were added in 2.56.0 (2026-08-19), the release that also reflected the Files and Skills APIs becoming generally available. The minimum is now 2.56.0.
6. **Recognize the `content_too_large` error code of the `web_fetch` tool.** It was added in 2.62.0 (2026-09-10).

The result is 2.62.0. That release also carried two streaming performance improvements: it appended tool input JSON in place, and it buffered text deltas instead of rebuilding blocks for each delta.

A variation shows how the answer shifts. Suppose the team drops requirement 6 but wants `claude-fable-5-1` or `claude-mythos-5-1`. Support for those two models came in 2.60.0 (2026-09-01), which is later than 2.56.0, so 2.60.0 becomes the minimum, and the streaming improvements of 2.62.0 are not included.